Charts stay out of a financial data pack unless someone specifically requests them, and borders around every cell, multiple fonts or font sizes, and excessive decoration are barred. The workbook instead keeps one consistent font (typically Calibri or Arial 11pt) and minimal borders. Headers are bold and left-aligned with their row and column panes frozen, numbers sit to the right, and sub-items are indented two spaces. Subtotals have a single underline above them and final totals a double underline below. These presentation standards come from datapack-builder in Anthropic's Investment Banking plugin.